**Do I have to send a version or beta header when listing a workspace's service account members in the Claude API? It's a beta endpoint, so I figured both were mandatory.**

Both are optional. The List Service Account Workspace Members endpoint (`GET /v1/organizations/workspaces/{workspace_id}/service_accounts`), part of the beta organization API, accepts `anthropic-version`, an optional string, and `anthropic-beta`, an optional array of AnthropicBeta values. In curl, a version header looks like this:

```bash
-H 'anthropic-version: 2026-10-21'
```

The credential is the part you cannot skip. The request needs an OAuth access token with the `org:admin` scope, and Admin API keys are not accepted.